An organization can find Enterprise Frontier Safeguards (EFS) closed to it on Amazon Bedrock because of a contract it already has with Anthropic. A second company might assume that a similar contract with its cloud provider clears it to send protected health information (PHI) under EFS, which it does not. The contract in both cases is a Business Associate Agreement (BAA). With Anthropic, it means EFS is currently unavailable for that organization on this platform. With the cloud provider, the ban on PHI traffic stays in force.